**Q: I figured smokers in our trial could wear a patch while they're in the clinical unit. Doesn't the NIH-FDA sample language allow that?**

It does not. The example text in Section 5.3 of the NIH-FDA Phase 2/3 clinical trial protocol template, part of the clinical-trial-protocol skill in Anthropic's anthropics/healthcare repository, says tobacco users will be instructed that nicotine-containing products, including nicotine patches, are not permitted while they are in the clinical unit. The same example asks participants to abstain from strenuous exercise for a number of hours, which the writer specifies, before each blood collection for clinical laboratory tests. Light recreation such as reading or watching television is allowed. Participants are also asked to minimize interactions with household contacts who may be immunocompromised. This is customizable example text.